A print shop's Makefile has a sync target that points at a whole folder, so that new quote-drafting agents get picked up without editing it. The preview lists resources that nobody on the team recognizes.

The cause is how `ant apply`, the `ant` CLI command that syncs Claude Managed Agents definition files, treats `.` or any directory: it walks the directory and also creates whatever else looks like a resource. A Claude Code plugin in the repository is a typical culprit, since its `agents/*.md` and `skills/*/SKILL.md` files resemble resource definitions. The user ends up with resources built from files they never read.

The target should list each file by name:

```sh
ant apply --dry-run -v agents/quote-drafter.md environments/quote-drafter.yaml
ant apply agents/quote-drafter.md environments/quote-drafter.yaml
```

Each additional agent then means one more explicit path in the command.